**Preventing cut-off replies at the highest effort levels**

A long deliverable from Claude Fable 5.1 can end before it is finished when reasoning uses up part of the token allowance that the developer intended for the answer. Reasoning and reply draw on a single shared limit, and the model can think at greater length at `xhigh` and especially `max` effort. Budget for the thinking plus the final text when setting the parameter that controls this limit, `max_tokens`.